**Passing state from my mod into the shader**

*How do I send a variable from `register.js` to my backdrop shader, and get it to update when it changes?*

Declare the number in the shader file with its range. A Claude Code mod's shader can declare up to eight:

```typescript
const { warm } = values({ warm: [0, 1] })
```

Then set it in the mod through the `Shader` element's `values` prop, as in `values: { warm }`. Changing your variable is not enough by itself. After the state changes, ask for a redraw so that the new numbers get sent:

```javascript
warm = 1 - warm
$.ui.invalidate('ui.render')
```

`values` is imported from `claude-code/shader`. All of this applies to shader backdrops in the Desktop app's Code tab, with Claude Code v2.1.326 or later.